**Preventing unwanted pushes from an agent session**

From the start of a Claude Managed Agents (beta) session to its end, sandbox code is able to fetch from a mounted repository and push to it using the credential provided for that repository. An agent that only answers questions about a codebase has no reason to push, so it should not be granted write access. The way to set that scope is a fine-grained GitHub token holding the fewest permissions the task requires.